Jonas maintains monitoring for an online retailer whose trace backend was set up to cover the whole organization, with no individual workspaces picked out. He tries to drop one noisy staging workspace from it and gets a 400 error, although both IDs are correct.

He is calling the Claude API's beta Remove a Telemetry Destination Workspace endpoint:

```
DELETE /v1/organizations/telemetry_destinations/{destination_id}/workspaces/{workspace_id}
```

Its job is to take one workspace off the workspace list of a telemetry destination, the receiver of workspace spans. His destination has `workspaces.type` set to `all`, and such a destination has no list, so the API returns 400. The call has something to act on only where the destination uses an `include` or `exclude` list. The error differs from 404, which means the workspace isn't on an existing list.